`expires_in_seconds` makes a Claude Files API upload temporary. In TypeScript (SDK 0.119.0 or later) it is a sibling of `file` in the object given to `client.files.upload`.

```typescript
import Anthropic, { toFile } from "@anthropic-ai/sdk";
import fs from "fs";

const client = new Anthropic();

const temporary = await client.files.upload({
  file: await toFile(fs.createReadStream("report.pdf"), undefined, {
    type: "application/pdf",
  }),
  expires_in_seconds: 86400,
});
```

Two cautions apply. After the file expires, a message that references it fails. Expiry is also not a guaranteed-deletion control, so read the File expiration documentation before relying on it for data handling.